**Getting credit for a cached prefix after a Claude Fable 5 block**

An application that handles its own retry after a Claude Fable 5 classifier block needs a way to carry the prompt prefix it had cached over to Claude Opus 4.8 at the cache-read rate. The blocked response supplies this in `stop_details` as `fallback_credit_token`. Code should expect `null` whenever the blocked request had no billable cached prefix. Requests that use the server-side `fallbacks` parameter have no token to redeem, because the reduced rate applies to them automatically.